Tomás maintains a desktop assistant that talks to Model Context Protocol (MCP) servers, and he upgrades his SDK dependency only occasionally. He worries that one upgrade could make a feature he relies on vanish with no earlier warning in his build output.

SEP-2596, MCP's feature lifecycle and deprecation policy created 2026-04-17, describes this risk. Its Tier 1 SDK obligations put a Deprecated marker into official SDKs. But if a Tier 1 SDK supports only the latest specification revision, someone who updates between releases can jump straight from a revision that predates the deprecation to one that postdates the removal. That consumer never sees the Deprecated marker. SEP-2596 raised this as an open question without fixing it, so Tomás should not count on the SDK marker alone when he skips versions, and should read the specification changelog as well.